`/legal-clinic:ramp` onboards a new semester's students to a law school clinic's procedures, tools and case-handling norms. It belongs to the legal-clinic plugin in Anthropic's claude-for-legal GitHub repository, alongside `/legal-clinic:semester-handoff`, which builds per-case transition memos for the incoming cohort. The plugin's setup skill, cold-start-interview, has Claude suggest that the professor run `/ramp` personally as a first task, to see what students will see at the start of the semester.